Marisa is the Primary Owner of a logistics company's Claude Enterprise organization. Several dispatchers have forwarded her messages from Anthropic about new features and usage tips, asking why these arrive when nobody signed up for them. She has been telling each person to set up an inbox filter.

The control she needs is **Email updates from Anthropic**, a setting for organizations on Enterprise plans. When it is on, Anthropic sends members emails that help them get more from Claude, including new features, tips, and occasional offers. It is on by default, which explains why the dispatchers receive them. Marisa can turn it off for the whole organization by going to **Anthropic support and updates** (in some organizations, **Anthropic updates**), switching it off, and selecting "Turn off." The setting isn't available for every Enterprise organization, so an Owner who doesn't see it should contact Support.